For weeks, Priya has been copying tile and cabinet prices into a notes app next to screenshots of kitchens that she admires. The list is long and unsorted, and it does not tell her which purchases matter most.

Claude can turn the screenshots into a renovation plan when the request covers the right steps. Priya uploads the images and asks Claude for three things: identify the style in the saved pictures, explain what defines that style, and find materials that she can actually buy. She also requests a spreadsheet organized by material category. Grouping by category lets her compare costs and quality side by side and see which choices are worth investing in, which her running list of prices never showed.